`organization_installation_preference`, `organization_installation_preference_inherited` and `reach` are fields in a sample response from Get Plugin (`GET /v1/organizations/plugins/{plugin_id}`), part of the Claude API's Plugins API for Claude Enterprise organizations. The first and third hold strings, and the second is a boolean. The excerpt below gives example values for a Plugin named `code-review-helper`:

```json
{
  "organization_installation_preference": "auto_install",
  "organization_installation_preference_inherited": true,
  "reach": "contained"
}
```